**Q: Our C# batch job uploads scratch PDFs to Claude that only matter for a day or so. Can an upload be given a lifetime, and what range is allowed?**

Yes. Set `ExpiresInSeconds` on `FileUploadParams` when uploading through the Claude Files API. The value is a whole number of seconds, measured from the moment of upload. The minimum is 3,600 (1 hour) and the maximum is 7,776,000 (90 days). One day is 86400:

```csharp
FileMetadata temporary = await client.Files.Upload(new FileUploadParams
{
    File = new BinaryContent
    {
        Stream = File.OpenRead("doc.pdf"),
        FileName = "doc.pdf",
        ContentType = new("application/pdf"),
    },
    ExpiresInSeconds = 86400,
});
```

This uses `client.Files` in the Anthropic C# SDK, which needs version 12.41.0 or later and no beta header. The expiry is fixed once set.